**Worked example: flattening a cell-counting run**

The flattening guide of the instrument-data-to-allotrope skill, in Anthropic's Bio-Research plugin, turns hierarchical ASM JSON into CSV. Its simplified cell-counting input is:

```json
{
  "cell-counting-aggregate-document": {
    "device-system-document": {
      "device-identifier": "VCB001",
      "model-number": "Vi-CELL BLU"
    },
    "cell-counting-document": [{
      "measurement-aggregate-document": {
        "analyst": "jsmith",
        "measurement-time": "2024-01-15T10:30:00Z",
        "measurement-document": [
          {
            "sample-identifier": "Sample_A",
            "viable-cell-density": {"value": 2500000, "unit": "(cell/mL)"},
            "viability": {"value": 95.2, "unit": "%"}
          },
          {
            "sample-identifier": "Sample_B",
            "viable-cell-density": {"value": 1800000, "unit": "(cell/mL)"},
            "viability": {"value": 88.7, "unit": "%"}
          }
        ]
      }
    }]
  }
}
```

The outer `cell-counting-aggregate-document` holds a `device-system-document` and a `cell-counting-document` array. Inside the array, a `measurement-aggregate-document` holds the analyst, the time and a `measurement-document` array. Each quantity is an object with a `value` and a `unit`.

First collect the shared fields. `device-identifier` becomes `instrument_serial_number`, `model-number` becomes `instrument_model`, `analyst` keeps its name, and `measurement-time` becomes `measurement_datetime`.

Then read each measurement. `sample-identifier` fills `sample_id`. The density object splits into `viable_cell_density` and `viable_cell_density_unit`, and `viability.value` fills `viability_percent`.

Because every measurement gets its own row with the metadata repeated, two samples produce two rows:

```csv
sample_id,viable_cell_density,viable_cell_density_unit,viability_percent,analyst,measurement_datetime,instrument_serial_number,instrument_model
Sample_A,2500000,(cell/mL),95.2,jsmith,2024-01-15T10:30:00Z,VCB001,Vi-CELL BLU
Sample_B,1800000,(cell/mL),88.7,jsmith,2024-01-15T10:30:00Z,VCB001,Vi-CELL BLU
```

This simplified output differs from the guide's standard column set for cell counting. That set consists of `sample_id`, `viable_cell_density`, `viable_cell_density_unit`, `total_cell_count`, `viability_percent`, `average_cell_diameter`, `average_cell_diameter_unit`, `analyst`, `measurement_datetime` and `instrument_serial_number`.